**How far back can a first-time export of local sessions reach?**

*Sizing a backfill of Cowork and Claude Code transcripts through the Compliance API.*

That depends on the settings of the Claude Enterprise organization that ran each local session (a session on a user's machine):

- By default, captured content is stored for 6 years from capture.
- A finite custom conversation retention period, set for chats or for all data, replaces the default whether it is shorter or longer.
- With HIPAA readiness enabled, the 6-year default does not apply. Content is stored for 30 days from capture, or for the custom period if that is shorter.

Sessions that ended before capture started for the organization are not listed, regardless of retention.